Self-hosted runners changed how they hand system prompts to Claude Code in version 2.1.281. They now pass the prompts as private files instead of command-line text, so large prompts no longer fail the launch. The change requires action from anyone with a wrapper or `command` hook that appends a system prompt flag, since those must switch to the file forms:

```text
--system-prompt         ->  --system-prompt-file
--append-system-prompt  ->  --append-system-prompt-file
```